**Q: Since I manage everything from the Claude Console anyway, will my Ultra plan's monthly credits pay for Claude requests that I send through a cloud platform?**

No. The monthly API credits included with Claude Max, Ultra, and Team plans apply only to the Claude API on Claude Platform, and they aren't available on any cloud platform. Using the Claude Console alongside a cloud platform doesn't create an exception. To put the $200 USD from an Ultra plan to use, link a Console organization to the plan and make your requests on Claude Platform in that linked organization.